Conversations in a home-renovation planner stretch over months, and its developer wants to know which help a Claude model offers for handling all that history. A Python check that reached deep into the model's details stopped working when one nested value turned out to be empty.

The Claude Models API reports context management support at `capabilities.context_management.supported`. One of its sub-entries, `context_management.compact_20260112`, can be `None`, so it has to be tested before use. The whole `capabilities` object can be `None` as well, which calls for two guards in the Python SDK:

```python
m = client.models.retrieve("claude-opus-4-8")
if caps := m.capabilities:
    print(caps.context_management.supported)
    compact = caps.context_management.compact_20260112
    if compact is not None:
        print(compact)
```

The model ID here is that of Claude Opus 4.8. All of these fields are typed attributes, and reading them with brackets raises `TypeError`.